Counting the tokens in the visible text of a Claude API reply gives the wrong output charge when thinking is in use. Claude's complete reasoning is billed along with the answer, and the text on screen does not reflect all of it. A cost dashboard should therefore take the billed figure from the response itself, where it is reported as `usage.output_tokens`.